**Default thinking needs no change for answer-only apps**

Default thinking behavior on Claude Platform has Claude reason before answering when a request calls for it, while the response omits the text of that reasoning. An app can keep this default when it shows users only answers and when the quality and cost of those answers meet its needs. If the remaining wish is to have the same response written sooner, the feature to use is fast mode.